**One-page briefing for an architecture board: Claude structured outputs**

**Purpose.** A product team proposes to adopt structured outputs with an Opus model. The feature lets a request include a JSON schema that Claude's response then follows. This briefing covers where it runs, which Opus IDs qualify, and what is retained.

**Where it runs.** Seven platform entries carry stable status. Grouped by provider:

- Anthropic's own endpoint: the Claude API.
- Amazon: Amazon Bedrock, Amazon Bedrock (bedrock-runtime), and Claude Platform on AWS.
- Google: Claude Models on Google Cloud, once as Anthropic managed and once as Google managed.
- Microsoft: Microsoft Foundry.

**Opus candidates.** The team can pick from seven supported Opus models. Newest version number first, they are `claude-opus-5-6`, `claude-opus-5-5`, `claude-opus-5`, `claude-opus-4-8`, `claude-opus-4-7`, `claude-opus-4-6` and `claude-opus-4-5-20251101`. The last of these ends in a date. One other supported model is listed that way, `claude-haiku-4-5-20251001`, which is worth knowing if a shared configuration file also records Haiku models.

**What is retained.** Under Zero Data Retention (ZDR), eligibility for structured outputs is "qualified", and three statements make up that rating:

1. Prompts and Claude's outputs are not stored.
2. The JSON schema from the request is cached. The cache lasts up to 24 hours, and the period runs from the schema's last use.
3. Restrictions apply to Covered Models.

**For the minutes.** Record the chosen platform entry by its full name, since Amazon Bedrock and Google Cloud each appear in two forms, and record the Opus model by its exact ID.